**The `/chrome` Status line showing Enabled**

`/chrome` is the Claude Code command to run when Claude reports that its `mcp__claude-in-chrome__*` browser tools are unavailable in a CLI session. Run it in that same session and read the `Status` line. A status of **Enabled** means you should first ask Claude once more to use the browser tools. If Claude still lacks them, run `/permissions` and remove any deny rule on `mcp__claude-in-chrome`.